A business owner reviewing a drafted proposal reads seven parts in a set order. First comes a heading, "Proposal — <customer>, <job in four words>", then the total in bold with one line on how it was priced. A "Based on" line lists the comparables (past jobs behind the price) with dates and amounts. "Open assumptions" and "Worth knowing before you send" follow, then the attached DOCX and PDF, and finally a send question. This sequence comes from the output template of the proposal-builder skill in Anthropic's Small Business plugin.